**Is publishing needed to test Claude sign-up from a connector?**

Trying beta sign-up with Claude on a test server, meaning a copy of the connector and authorization server outside the listing, works with an unpublished OAuth app. If the main app is a confidential client, for example, the developer creates another confidential client, configures it the same way, enters the test server's redirect URI, and hands its client ID to that server. This second app is the test app.